`always_ask` is the Claude Managed Agents permission policy that routes a tool's calls to the client for a decision. It is written `permission_policy: { type: 'always_ask' }`. Calls to such a tool evaluate to `ask`, which shows on the tool-use event as `evaluated_permission === 'ask'`. The session then goes idle and stays that way until the client replies with a `user.tool_confirmation` event. Async tools are the exception: only the individual call waits for the decision, and the idle might not come at all.